**I'm new to the Claude Compliance API. How do I see the roles an organization has, and can I pull up just one of them instead of the whole set?**

You can do both, with two related endpoints. The API calls these roles Compliance Roles. To list the Compliance Roles of an organization, request the `roles` collection:

```
GET /v1/compliance/organizations/{org_uuid}/roles
```

To retrieve a single Compliance Role, add its identifier to the end of that path:

```
GET /v1/compliance/organizations/{org_uuid}/roles/{role_id}
```

In both requests `{org_uuid}` identifies the organization, and in the second one `{role_id}` picks out the role. The Claude Compliance API names the first operation "List Compliance Roles" and the second "Get Compliance Role".